**Q: I read the directory terms when I submitted my plugin. Surely that version is the one that binds me until Anthropic emails me a new one to sign?**

That isn't how the Anthropic Software Directory Terms work. Anthropic reserves the right to modify them at any time without prior notice, so you shouldn't wait for an email. Acceptance happens through your conduct: if you continue to submit or maintain software in one or more Anthropic directories after a change, that constitutes acceptance of the revised terms. Maintenance counts as well as new submissions, which means that continuing to maintain your existing plugin in a directory after an update is enough to accept the new version.